Assuming that nothing changes after a participant leaves a trial is the premise of last observation carried forward, known as LOCF. As a way to handle missing data, it is generally not recommended, with one exception: when it is the standard in the field. That caution comes from protocol Section 9.4.10 in Anthropic's clinical-trial-protocol skill, found in the anthropics/life-sciences GitHub repository.